Traders, investors, and energy professionals around the world are the groups said to trust the independent research firm behind one of the Claude marketplace's plugins. The claim comes from that plugin's own listing, which offers access to the firm's research and data on energy markets. Both the firm and the plugin are called Energy Aspects.